**`/claude-api hillclimb` and `build-eval` in Claude Code 2.1.359**

`/claude-api hillclimb` and `build-eval`, both part of the `/claude-api` skill in Claude Code, received two improvements in version 2.1.359, released January 5, 2027. They began to suggest more test cases when repeat runs won't help. They also began to warn that the gain they report may run high, so the reported figure can overstate the improvement.